**`/capture` and `/debrief` in Unpaid Intern compared**

Unpaid Intern, a plugin on the Claude marketplace, has two commands that record what people have agreed to do. They differ in how much they handle at once. The descriptions below come from the plugin's listing.

| | `/capture` | `/debrief` |
|---|---|---|
| Works on | One commitment | A transcript or notes |
| Result | A logged commitment | Decisions, follow-ups, a meeting row and sources |
| Details named in the listing | Owner, date, deliverable, source | The four outputs above |

The narrower command is `/capture`. It deals with a single commitment and records who owns it, its date, what is to be delivered and where it came from. The broader one is `/debrief`, which starts from a body of meeting material and draws several kinds of record out of it. Provenance appears in both descriptions: `/capture` logs a source, and `/debrief` lists sources among its outputs.

Both commands fit the plugin's overall claim. The listing says that Unpaid Intern converts meeting transcripts, docs, tickets and email into a morning briefing, meeting prep, status updates and follow-ups with owners and dates, and that these are all held in plain files owned by the user.

The plugin's `unpaid-intern` component supplies a plain-file workspace for projects, decisions, follow-ups and meeting notes. The listing calls it a portable second brain for knowledge work, and adds that it can optionally make live reads of mail, chat, calendar, tracker and similar tools.